**Briefing: keeping a Zapier build within what the owner approved**

The build-connector skill in Anthropic's small-business plugin has three practices that keep an owner's understanding of a Zapier build aligned with what is really installed.

The first concerns expectations. To many owners "Zapier" means Zaps, the standing automations that run without Claude. The skill has Claude say which mode the build uses. When it uses on-demand actions, which Claude calls only while a skill runs, the suggested line is "no Zaps, nothing runs in the background, Zapier is just the pipe." Left unsaid, the owner will wonder what invisible machinery got installed.

The second concerns the moment of consent. Checking an app with `manage_zapier_connections` and its `selected_api` identifier returns an auth URL if there is no connection yet (`connectAuthUrl`, in Zapier's error text). The owner follows it and signs into their tool on Zapier's page rather than in chat. No action can run before that, which is why the skill calls the click the natural consent moment.

The third concerns what ends up switched on. The skill cautions that `enable_zapier_action` can grant more than was requested. Omitting the action name enables all of the app's actions, delete, send-email and raw API request among them. Naming one action can still bring in a related bundle, so a single "find" request may enable four. The required routine, every time, is to enable, read back the live list with `inspect_zapier_actions`, and remove whatever the scope didn't name with `disable_zapier_action`. In the skill's example, an owner who approved read-only lead pulls must not end up with a live delete action they never heard about.